**Browsing, setting, or clearing effort from inside a Claude Code session**

To discard the effort level (the amount of reasoning) that you saved for the model you are currently running, type `/effort auto` in Claude Code. When you already know which level you want, name it after the command, as in `/effort medium`, and it is applied without a menu. If you would rather pick visually, enter `/effort` alone, which brings up an interactive slider.